# The Token Count API in the Claude API

The Claude API includes an endpoint that measures a request without running it. `POST /v1/messages/count_tokens`, known as the Token Count API, reports how many tokens a Message contains, and the count covers tools, images and documents. No Message is created by the call.

## Headers

The beta version of the endpoint recognizes four headers, all optional: `anthropic-version`, `anthropic-beta` (an array of beta names), `anthropic-user-profile-id` and `anthropic-workspace-id`.

## Body

Two body parameters form the core of a request. `messages` holds the conversation, and `model` names the model that would complete the prompt. The following parameters are optional on the beta endpoint: `billing_policy`, `cache_control`, `compaction`, `context_management`, `mcp_servers`, `output_config`, `resumption`, `speed`, `system`, `thinking`, `tool_choice` and `tools`.

A minimal body looks like this, where `MODEL_ID` stands for the identifier of the model you use:

```json
{
  "model": "MODEL_ID",
  "messages": [{"role": "user", "content": "Hello, Claude"}]
}
```

## The shape of the conversation

Every entry in `messages` is an object with a `role` and a `content`. A request may carry one `user` message or a longer exchange of `user` and `assistant` messages, up to a ceiling of 100,000 messages. Claude models are trained on turns that alternate between `user` and `assistant`. When a request has two or more turns in a row with the same role, they are combined into a single turn.